**Reusing prompt context to save money and time**

When an application sends Claude the same prompt context more than once, it can cache that context and reuse it, which lowers cost and speeds up responses. In the Claude API this capability is called prompt caching. Developers who want to see it in use can read "Prompt caching through the Claude API", an August 2024 recipe in the Claude Cookbook.